The word "legacy" next to Claude Haiku 4.5 alarmed the solo developer of a wedding-planning app, whose guest-list importer depends on that model. He started drafting an outage notice, assuming that the model had already been switched off.

No notice is needed. The full status of Claude Haiku 4.5 is Active (legacy): the model is still available, although it is no longer the current Haiku model. Its retirement commitment reads "not sooner than October 15, 2026." That wording sets the earliest possible retirement date and does not announce a shutdown on that day.

His useful next step is to plan a move. Anthropic suggests considering migration to Claude Haiku 5.5, the current Haiku model, and the guide at https://platform.claude.com/docs/en/models/haiku-5-5/migration-guide describes what changes when coming from Claude Haiku 4.5.